A developer joining a team that uses the Zoom plugin for Claude wants to know where one skill's guidance came from before she relies on it. The plugin is partner-built and lives in Anthropic's knowledge-work-plugins repository, and the skill she cares about is `probe-sdk`. Its file `references/source-map.md`, titled "Probe SDK Source Map", answers her question by listing the crawled Zoom docs, which are local raw copies of five pages:

```
tools/zoom-crawler/raw-docs/developers.zoom.us/docs/probe-sdk/get-started.md
tools/zoom-crawler/raw-docs/marketplacefront.zoom.us/sdk/probe/index.md
tools/zoom-crawler/raw-docs/marketplacefront.zoom.us/sdk/probe/Prober.md
tools/zoom-crawler/raw-docs/marketplacefront.zoom.us/sdk/probe/Reporter.md
tools/zoom-crawler/raw-docs/marketplacefront.zoom.us/sdk/probe/global.md
```

The get-started page comes from developers.zoom.us, while the index, Prober, Reporter and global pages come from marketplacefront.zoom.us. The map also names one external validation source, `zoom/probesdk-web`, listed separately from the crawled docs. To check a claim in the skill, she can look for it in those five pages and then compare it with `zoom/probesdk-web`.